**I run promos for a small shop and need a closing screen for a sale video. My understanding is that Picsart Media Studio has ready-made templates I can start from. Is that correct?**

Yes. Starting from a built-in template is one of the uses named for Picsart Media Studio, the plugin that creates, edits, and renders videos and images in Claude. The marketplace listing's sample prompt is close to your case: "Use the end-card template to make a spring sale outro with a 'Shop now' button."

That prompt names the template (end-card), states the purpose (a spring sale outro), and specifies an element to include (a "Shop now" button). What comes back is an editable scene, so you can refine it and render it again.